Polishing a deck for a specific audience often comes down to one headline or one paragraph, and regenerating the entire slide for that is unnecessary. The user can select just the element in question and describe the change. A generic title reading "Regulatory Landscape" became "Regulation as a Growth Catalyst" after a request to make it more specific to the deck's story, with the slide body unchanged. Such edits to single objects are available in Claude for PowerPoint.